**One-line install for a Homebrew user**

Every command-line tool on Tomás's laptop came from Homebrew, and he would rather not download and unpack an archive by hand. He maintains a recipe-lookup server for the Model Context Protocol (MCP) and is ready to list it publicly.

The tool he needs is `mcp-publisher`, the official CLI for publishing a server's metadata to the MCP Registry. It installs either from a pre-built binary or through Homebrew, and the Homebrew route takes one command:

```bash
brew install mcp-publisher
```

To confirm that the installation worked, he runs:

```bash
mcp-publisher --help
```

The output should begin with "MCP Registry Publisher Tool" and list the available commands. Tomás should keep in mind that the MCP Registry is currently in preview, which means breaking changes or data resets may occur before general availability.